After giving Claude a scoreboard function, the developer of a pub-quiz hosting app tallied the prompt, the function's definition and the call and result, and still came up a few hundred tokens short of the reported total.

The gap comes from the Claude API itself. Whenever a request uses the `tools` parameter, the API automatically includes a special system prompt that enables tool use. The developer doesn't write it. Its tokens are separate from those of the tool definitions, the `tool_use` blocks (Claude's calls) and the `tool_result` blocks (the app's replies).

The size depends on the model and on `tool_choice`. On Claude Opus 5.6 with the default `tool_choice` of `{"type": "auto"}` and at least one tool, it is 285 tokens. That amount is added to the normal input and output tokens when the request's total cost is calculated, so the tally needs it as its own line.